Aisha leads a team of customer success managers (CSMs). After outages they usually receive an engineering retro, the engineers' internal look back at the incident, and each CSM rewrites it by hand before daring to send anything to an account.

When she asks Claude Cowork for an incident review, the fix is to name the audience up front. A prompt that opens this way does it:

```
Draft the customer-facing incident review for INC-4417.
```

The words "customer-facing" change the register of the writing. The result is the document that her CSMs forward to customers, as opposed to the engineering retro. Aisha puts the audience in the opening sentence and follows it with the inputs she wants pulled and the template she wants used.